**Our on-demand runners clean up by deleting their VM from the start script. Can they borrow the orchestrator's identity for that?**

They can't. In a setup with Claude Code's self-hosted Agent Proxy (public beta), the orchestrator, used for on-demand runners, needs an identity that sessions can't use, and the runners' identity is one that sessions can use.

When a runner's start script deletes its VM, permit each runner to delete only its own VM and no other. Your cloud may have no way to enforce a limit that narrow. If so, don't widen the runner's delete right as a workaround; delete finished VMs from outside the runner.